A former logistics manager has left his job to build a freight-quoting tool on Claude, and his co-founder asks him for a quick list of what Anthropic offers young companies like theirs before they spend a morning reading about it.

The answer is Claude Startups, Anthropic's program for founders building companies on Claude, which Anthropic expanded on October 6, 2026. The announcement names four member benefits up front. Members get a year of the Claude Team plan, API credits, special offers on tools that help with running an AI-native company, and office hours with Anthropic's Applied AI team. The co-founders would also need to know that an October 13, 2026 update said the current cohort was full and applications were paused.